# Briefing: Morningstar Credit Analytics in the Claude marketplace

**What it is.** Morningstar Credit Analytics is a listing in the Claude marketplace on claude.com. Its one-line description reads "Structured credit insights and analytics," and the listing carries an "Add to Claude" button for adding it to Claude.

**How it connects.** Morningstar describes the product as an MCP-powered connector. MCP stands for Model Context Protocol, and a connector of this kind gives Claude a set of named tools. According to Morningstar, the connector integrates the firm's investment data and its independent research directly into AI workflows.

**What it is for.** Morningstar names three kinds of work that the connector is meant to support:

1. Investment decisions
2. Due diligence
3. Portfolio strategy

**What it covers.** The tagline points to structured credit, while the longer description in the listing is broader. Morningstar says that clients can explore cross-asset coverage, meaning coverage that spans more than one class of asset, "including funds, equities, and beyond." The firm adds that this coverage is enhanced by forward-looking insights from its global analyst teams.

**Whose claims these are.** The descriptions of scope and purpose are written in Morningstar's own voice, with phrases such as "our MCP-powered connector" and "our global analyst teams." They are the provider's account of its product as it appears in the Claude marketplace.